Platform support is a filter applied to Claude API cost levers before any of them is sized. A lever is one way to cut spend, such as prompt caching or batch processing. Support on the first-party Claude API should not be assumed to carry over to Bedrock, Vertex, Foundry, Claude Platform on AWS, or Claude Models on Google Cloud (Anthropic managed). If the target platform cannot ship a lever, ranking it has no value, so it is dropped and recorded under "skipped" together with the availability reason.